Three requirements landed on one ticket for a concert venue's booking assistant: never let a run spend without bound, keep replying to the promoter while slow tools finish, and log in to the ticketing system's MCP server.

All three go in the request that creates a session in Claude Managed Agents (beta). A session is an agent instance inside an environment. In Python:

```python
session = client.beta.sessions.create(
    agent=agent.id,
    environment_id=environment.id,
    budget={
        "type": "limit",
        "max_list_cost": {"amount": "500", "currency": "USD"},
    },
    async_tools={"type": "enabled"},
    vault_ids=[vault.id],
)
```

`budget` caps spending, here at 500 cents ($5). `async_tools` lets the agent work and respond while tool calls run, and it changes how the client answers those calls. `vault_ids` points to a vault of stored OAuth credentials. The `budget` must be in this request, because a session created without one can't receive one later. Amazon Bedrock requires changes to most such samples.